The `path` body parameter of the beta Update a Memory endpoint (Claude API on Amazon Bedrock) has encoding and length limits. A path must be in Unicode Normalization Form C. It can be at most 1,024 bytes long, with a minimum length of 2. Three kinds of characters are excluded: control characters, format characters, and the line and paragraph separators U+2028 and U+2029. The parameter sets the new location of a memory within its memory store.